Setting `azure_base_url` in the manifest of the Claude Office add-in (Excel, PowerPoint, Word or Outlook) changes where Microsoft Foundry requests go, but not how they authenticate.

```
Without it: https://<resource>.services.ai.azure.com/anthropic/v1/messages
With it:    <azure_base_url>/v1/messages
```

Every Foundry request uses the new address, with the credential and headers that the resource itself would have received. A connection that uses an API key sends it as `x-api-key`. With keyless sign-in, where each user authenticates with a Microsoft Entra ID token, the token is sent as `Authorization: Bearer`.